**About 6,600 extra input tokens on a browser request**

A Claude API request that grows by roughly 6,610 input tokens, or roughly 6,670 on Claude Sonnet 5, before any screenshot or page text is returned is carrying a toolset definition. The increase consists of the tool use system prompt plus the definitions of the default member tools. It comes from declaring the browser use tool, `browser_toolset_20260801`, which is charged under standard tool use pricing. The lower figure applies to every supported model other than Claude Sonnet 5.